An accounting firm's automation specialist, Mei, keeps some skill folders in a storage bucket and others at a path inside the agent's sandbox. She wants one agent to use both.

The `skills` list of `anthropic_beta_bedrock_agent`, the Anthropic Terraform provider's resource for a Managed Agents agent on Amazon Bedrock, names the folders of skills available to the agent. An entry can use the optional `s3_mount` attribute or the optional `sandbox_path` attribute. `s3_mount` has three optional fields: `s3_uri` for the S3 folder, `mount_path` for where it appears in the sandbox, and `region`, the AWS Region of the bucket, such as `us-east-1`. Mei writes one entry of each kind:

```terraform
skills = [
  { s3_mount = {
      s3_uri     = "s3://bucket/folder/"
      mount_path = "/mnt/skills"
      region     = "us-east-1"
  } },
  { sandbox_path = { path = "/workspace/skills" } },
]
```